**Q: Only people with a seat in our Claude organization can use Claude in Slack, right?**

Not out of the box. By default, anyone in a channel where Claude Tag has been added can address it. An access toggle controls who can use Claude, and it is off by default on both the Team and Enterprise plans. While it stays off, anyone in the connected Slack workspace can use Claude, even someone with no Claude account.

That default has a billing consequence: while the toggle is off, a DM from a member who hasn't connected a Claude account can bill to your organization. To narrow access, an Owner turns on **Restrict to your organization** (Team) or **Restrict to roles with Claude Tag access** (Enterprise).